Some things Claude builds are useful briefly, get no maintenance and are ignored once time moves on. Others keep their value for a long time, are updated often or hooked to live data, and get opened regularly. In "How the Claude Code team uses Artifacts," Kevin Martin reports that the Claude Code team calls the first group ephemeral artifacts and the second living artifacts. The team makes plenty of both, and the line is not fixed, since an artifact can drift from one group to the other.